**Request bodies and `anthropic-beta` headers in fallback credit debugging**

The `anthropic-beta` header and the request body are the two things to log when a fallback credit retry doesn't match the refused request. Record them for both the refused request and the retry, then compare. Key order and whitespace play no part in the match. Fallback credit (beta `fallback-credit-2026-07-01`) lets a refused Claude request be retried on another model without paying twice to cache the conversation. A beta present on only one request can fail the match with the same message as a body difference.